# Deciding when a Claude Desktop on 3P credential helper may run again

Claude Desktop on 3P can obtain its inference token from a credential helper, an executable configured with `inferenceCredentialHelper`. Match your helper to one of the cases below.

**The helper can refresh silently.** Keep the default behavior. If the provider rejects the credential of a running session, Claude Desktop starts the helper again with `CLAUDE_HELPER_CONTEXT=mid-session-refresh`, an environment variable value that tells the script a user is waiting on a turn. Recovery happens without interrupting that user.

**The helper is safe only when a user has just started a session.** That situation is the `interactive` context. When the helper can't run safely in any other context, set `inferenceCredentialHelperSilentRefreshEnabled` to `false`:

```json
{
  "inferenceCredentialHelper": "/opt/corp/bin/corp-cred-helper",
  "inferenceCredentialHelperSilentRefreshEnabled": false
}
```

The app then holds on to the cached credential until the next session start. In place of a mid-session re-run, the user gets an expiry prompt.

**One hour is the wrong cache time.** The helper's output stays cached for `inferenceCredentialHelperTtlSec` seconds, and 3600 applies when the key is not set. Change this key to keep the output for a longer or shorter period.

**You are considering a TTL of two minutes or less.** Know what you give up. Claude Desktop normally checks the cached credential's expiry before each turn and refreshes it ahead of sending. At 120 seconds or below it skips that check, which leaves two triggers for the helper: the start of the next session, and a rejection by the provider in mid-session. To keep the refresh that happens before a turn, use a value above 120.